Conformance test code for a Model Context Protocol (MCP) proposal is examined in the conformance repository's ordinary pull request review. Two other questions are settled elsewhere: whether a given statement is a normative requirement, and whether the `sep-NNNN.yaml` traceability file has a row for every such requirement. SEP-2484, created 2026-03-27, assigns both of them to the SEP's sponsor, who is not asked to review the test code itself.